An on-call engineer for a sports-scores app should be able to check that Claude's monitoring export still works, without repointing it. The team granted a permission scoped to one workspace ARN, and it changed nothing.

On Claude Platform on AWS, the export target is a telemetry destination. Its routes under `/v1/organizations/telemetry_destinations` map to these `aws-external-anthropic` IAM actions:

```text
POST              CreateAccountTelemetryDestination
GET               ListAccountTelemetryDestinations
GET    /{id}      GetAccountTelemetryDestination
POST   /{id}      UpdateAccountTelemetryDestination
DELETE /{id}      DeleteAccountTelemetryDestination
POST   /{id}/test TestAccountTelemetryDestination
```

These six are account-scoped, so a workspace ARN has no effect on them; the statement needs `Resource: "*"`. The engineer gets the list, get and test actions. A destination can export telemetry from every workspace in the organization, in every region, so the create and update actions belong only with principals trusted with all of it. CloudTrail logs the six as Management events (control-plane operations).